Three hundred support transcripts to summarize one by one exceed what roster delegation in Claude Managed Agents (beta) can run simultaneously. Only 25 child threads fit in a session at a time, so a roster, the agent's list of delegates, would work through the transcripts batch after batch. Whenever the piece count passes that number, the job calls for a dynamic workflow run, a server-executed program that runs many agents in phases and finishes the pieces without batching. It is switched on with `"workflows": {"type": "enabled"}` on the `multiagent_20261001` type (unavailable on Amazon Bedrock).